**Q: I have the expiry of an MCP access token saved as the text `2026-04-15T00:00:00Z`. How should I pass that to `expiresAt` for a vault credential in the Anthropic Java SDK?**

Parse it first. On an MCP OAuth credential in a Claude Managed Agents vault (a store of MCP server credentials, in the `client.beta()` namespace), `expiresAt` is a `java.time.OffsetDateTime`. Your timestamp converts with a single call:

```java
import java.time.OffsetDateTime;

var auth = BetaManagedAgentsMcpOAuthUpdateParams.builder()
    .accessToken("xoxp-new-...")
    .expiresAt(OffsetDateTime.parse("2026-04-15T00:00:00Z"))
    .refresh(BetaManagedAgentsMcpOAuthRefreshUpdateParams.builder()
        .refreshToken("xoxe-1-new-...")
        .build())
    .build();
```

That example uses the update builder. The create builder, `BetaManagedAgentsMcpOAuthCreateParams`, takes its `expiresAt` in the same form, so one parsing step serves both creating and rotating a credential.